**Why an embedded site can load in testing but not after publication**

A tester who allows an embedded website in Claude and watches it load has met only the testing condition. That permission step applies to custom connectors, the MCP servers added by URL, where embedded sites are available for them. Published connectors follow another rule with two parts: the directory listing must be Verified, and it must allow the site's origin. Both rules govern websites embedded in an MCP App.